**A 400 error caused by another agent's model**

An agent on a fully supported model can still fail at session creation with a 400 error. In the Claude Managed Agents beta, this happens when one of the agents that it lists runs on a retired model. Take an agent named Planner that lists an agent named Researcher. Moving Researcher to a supported model produces a new version, but Planner's list keeps referring to the old one. A second update, made to Planner, points its list at Researcher's new version.